Services at a food-delivery marketplace are written in several languages. The dispatch service is in Go, the merchant portal is in PHP and the menu importer is in Rust. Each owner wants to read the company-wide Claude ceilings, and one has started hand-building HTTP requests because he couldn't guess the method name.

The Anthropic SDKs already expose the organization endpoints of the Rate Limits API, which need Admin API credentials. The accessor is spelled to suit each language:

| Language | Accessor |
|---|---|
| Go, C# | `client.Organization.RateLimits` |
| PHP | `$client->organization->rateLimits` |
| Rust | `client.organization().rate_limits()` |
| Java | `client.organization().rateLimits()` |
| TypeScript | `client.organization.rateLimits` |
| Python | `client.organization.rate_limits` |

Java and Rust reach the endpoints through method calls with parentheses, while Python and TypeScript use plain attributes that differ only in snake case versus camel case.